# Questions and answers: moving from a port forward to outside access

*For self-hosted Claude Managed Agents on Kubernetes, with a new install's object names.*

**How does the `ant` CLI reach the server during a first test?**
With the server's port forwarded to your machine, two variables do it. The key is the server API key, read from the `cma-server-keys` Secret:

```bash
export ANTHROPIC_BASE_URL=http://127.0.0.1:8400
export ANTHROPIC_API_KEY=$(kubectl -n cma-server get secret cma-server-keys -o jsonpath='{.data.CMA_SERVER__API_KEY}' | base64 -d)
```

**Can outside applications connect straight to port 8400?**
Add TLS first. That port serves plain HTTP, and application requests carry the server API key. Place a TLS-terminating ingress or load balancer in front of the `cma-server` Service before external clients connect.

**May the proxy rewrite paths or change headers?**
No. Both must arrive as the client sent them.

**What about buffering, caching, and retries?**
Responses pass through unbuffered, and none may be cached. Once a server has accepted a `POST`, the proxy must not resend it.

**Which size and time limits apply?**
Allow request bodies of up to 32 MiB, and raise the limits for uploads if you use the Files API. Set the default read timeout to 2 minutes. Git requests, whose paths match `^/cma-[a-z]+/git/`, get a 10-minute read timeout.

**Who keeps traffic away from a server that isn't ready?**
The `cma-server` Service handles that already. If your load balancer goes to the pods directly, have it probe each pod's `/cma-server/readyz` and pass over any that returns `503`.

**How do I confirm the setup?**
Run `curl -s https://<host>/cma-server/healthz` from outside the cluster and look for `{"status":"ok"}`.